**Where a space is fine and where it isn't**

A space means different things in the two optional `auth` fields used when a Claude Managed Agents agent authenticates as itself. In the list of requested permissions, a space separates one OAuth scope value from the next, and the values may not include scopes reserved by Anthropic. In the account identifier, spaces aren't permitted, and only printable ASCII is valid, so `acme-prod` fits while `acme prod` does not. The first field is `scope` (`Scope` in C# and Go) and the second is `aud_tenant`, both on the `wag` credential for workload authorization grants (beta).